During code review on a crossword-generator app, a reviewer stops at a comment above the call that loads the team's packaged clue-writing rules: "nothing from this step is kept." The author admits he guessed, having heard that zero data retention exists on Claude Platform.

The packaged rules are a custom Agent Skill, and the comment is wrong. Agent Skills is not covered by zero data retention (ZDR) arrangements. Anthropic's standard data retention policy applies to two kinds of data:

* **Skill definitions**, here the clue-writing Skill itself
* **Execution data** from running the Skill

The feature is not ZDR-eligible, so having such an arrangement would not change the answer for this step. The author replaces the comment with an accurate one: "Uses Agent Skills; Skill definitions and execution data are retained under Anthropic's standard data retention policy, not ZDR."